Clearing a cross-origin (CORS) error when a Zoom Video SDK web frontend calls its signature endpoint can be done in three ways. The backend can be configured for CORS with explicitly named origins, or both sides can be moved to HTTPS. The third option, and the one recommended by the partner-built Zoom plugin's web reference in `knowledge-work-plugins`, is to proxy the endpoint to the same origin with nginx.